**Enforce verdicts** and **Validate tool calls** do not take effect the moment you toggle them in Inference hooks, the Claude Enterprise feature that holds checked items for an AI security server's verdict. A change to either takes about a minute to reach every Anthropic server. The same delay applies to the other switches and values that control what is checked, such as the beta **Check files** switch. Requests already in flight when **Enforce verdicts** changes complete under the old setting.